**Q: What can I do with Managed Agents deployments from Python? Specifically, how do I delete one I no longer need?**

No delete method is listed for deployments in the Anthropic Python SDK, but there is `archive(deployment_id)`, which POSTs to `/v1/deployments/{deployment_id}/archive`.

Deployment management lives on the beta resource `client.beta.deployments` and works with `BetaManagedAgentsDeployment` objects. Besides `archive`, you get `create(**params)` for a new deployment (POST `/v1/deployments`), `retrieve(deployment_id)` to fetch one, `update(deployment_id, **params)` to change it (POST `/v1/deployments/{deployment_id}`), and `list(**params)` to page through them. That makes deployments unlike sessions, where `client.beta.sessions` offers both `delete` and `archive`.

```python
deployment = client.beta.deployments.archive(deployment_id)
```